If 5 minutes, the default lifetime in Claude API prompt caching, is too short for an application, a cache entry can be given one hour instead. The longer time-to-live has to be requested explicitly on the marked content block. In TypeScript the change is a single added property, `ttl`, holding the string `"1h"`:

```typescript
// default: 5 minutes
cache_control: { type: "ephemeral" }

// explicit: 1 hour
cache_control: { type: "ephemeral", ttl: "1h" }
```